Mei, a junior front-end developer, has been asked to reorganize her team's style guide. The current file mixes color values, buttons and entire login forms in one long list, and she needs a sensible way to sort them.

The design-system skill in Anthropic's Design plugin divides a design system into three parts. Design tokens are the atomic values that define the visual language, such as colors and spacing. Components are reusable UI elements with defined variants, states and sizes. Patterns are common UI solutions that combine components, such as forms and navigation.

Following that division, Mei files the color values under tokens, the buttons under components and the login form under patterns, since a form is assembled from several components working together.